Inbound traffic to the trace collector of a furniture-repair quoting app grew overnight, though usage was flat. The access log shows that requests from Claude stopped carrying their compression header right after a faulty proxy rule briefly answered `415`.

This matches how OpenTelemetry export works on the Claude API. The API normally compresses span deliveries with gzip and marks them with this header:

```
Content-Encoding: gzip
```

If the endpoint answers a compressed request with `400`, `406`, `415` or `422`, the API sends the same spans again right away without compression. It then usually leaves later requests to that destination (the registered OTLP endpoint) uncompressed for about a day.

Repair the proxy rule so that gzip bodies are accepted. Have the receiver check `Content-Encoding` on each request and handle both compressed and uncompressed bodies.